An object schema with `properties`, a `required` list covering all of them and `"additionalProperties": false` describes the JSON that a developer wants back from Claude. In a Messages API body, that schema is wrapped with `"type": "json_schema"` and placed at the same level as `model`, `max_tokens` and `messages`. The wrapper is `output_config.format`, the field for JSON outputs, and the fragment below shows it.

```json
"output_config": {
  "format": {
    "type": "json_schema",
    "schema": {
      "type": "object",
      "properties": {
        "email": {"type": "string"},
        "demo_requested": {"type": "boolean"}
      },
      "required": ["email", "demo_requested"],
      "additionalProperties": false
    }
  }
}
```